When a new request arrives at a Java service built on Claude Managed Agents (beta), the handler should open a session and leave agent creation alone. The agent made earlier still exists, because agents persist: the rule is to create once and reference by ID. Each `client.beta().sessions().create` call receives the same stored identifier. That identifier came back when the app ran `client.beta().agents().create` from the Anthropic Java SDK, outside of request handling.